# Questions and answers on the beta Create a Message endpoint of the Claude API

**Which headers does `POST /v1/messages` accept in beta?**
There are four, all optional. `anthropic-version`, `anthropic-user-profile-id` and `anthropic-workspace-id` are strings, and `anthropic-beta` is an array of beta values.

**Does `max_tokens` cap the total output of a request?**
Not always. The cap holds per call to the requested model. With server tools, one request can involve more than one model call, which is why `usage.output_tokens` may end up above `max_tokens`.

**Is `max_tokens: 0` useful?**
Yes. A request with that value populates the prompt cache, and no response is generated.

**What does an empty `transformations` object on an image block do?**
It is equivalent to leaving the field out. `transformations` controls the changes the server makes to an image before the model observes it, with each key naming a condition and each value selecting a transformation. Keys that are not listed stay at their default behavior.

**What can describe a `document` content block besides its `source`?**
The block accepts an optional `title`, an optional `context` string and an optional `citations` config:

```json
{
  "type": "document",
  "source": {"type": "url", "url": "https://example.com/manual.pdf"},
  "title": "Bike manual",
  "context": "Covers the commuter model",
  "citations": {"enabled": true}
}
```

A `title` runs from 1 to 500 characters, `context` needs at least 1 character, and `enabled` is a boolean.